A backend developer at a small logistics firm runs most of her company's systems on Amazon Web Services (AWS). She wants an AI agent to be able to work with those cloud services, and she would rather not build and host a connector herself.

The AWS MCP Server answers this need. It is a managed server that gives agents access to AWS through MCP, a protocol for connecting agents to outside tools. In the Claude marketplace it appears under the shorter name "AWS MCP", with the description "Give agents secure access to AWS via MCP".

Because the server is managed, the developer is connecting to an existing service instead of writing one. To get it, she finds the "AWS MCP" listing in the Claude marketplace, where the page offers an "Add to Claude" link that opens in a new tab.